SEP-1699, a Model Context Protocol proposal created on 2025-10-22, rewrites one rule of the Streamable HTTP transport, which uses server-sent events (SSE). The old wording was: "The server SHOULD NOT close the SSE stream before sending the JSON-RPC response for the received JSON-RPC request". The replacement wording is: "The server MAY close the connection before sending the JSON-RPC response if it has sent an SSE event with an event ID to the client". SEP-1699 is a Final, historical record, and the current MCP specification remains authoritative.